An inventory script for a sheet-music library fetches the first batch of stored scores, then gets a 400 error when it asks for the batch after the last item. The loop came from an old tutorial and sends `after_id`, while the script sends no beta header.

The Claude Files API pages lists in two ways, depending on the `files-api-2025-04-14` header. With it, the response is `{ data, has_more, first_id, last_id }` and the cursors are `before_id` and `after_id`. Without it, the response is `{ data, next_page }`, and those two cursors return a 400 error. One exception covers requests carrying `anthropic-beta: managed-agents-2026-04-01`, where they are still accepted.

The script should pass `next_page` back as the `page` query parameter of `GET /v1/files`. To check a known set of scores, it can send up to 100 `ids[]`, which cannot be combined with `page` or `limit`.